To be told by email that an agent was paused, or that a daily check found new high-risk sessions, the operator of a self-hosted Claude Managed Agents server connects it to an SMTP server. This is a one-time configuration made on the server itself. The feature that generates both kinds of message is risk detection, and the order matters: finish the email setup first, then turn on risk detection for your agents.